**Research Phase of the Debate Practice Simulator**

The Research Phase is the first of three phases in the Debate Practice Simulator, the React artifact that Claude creates in the Claude Academy debate practice example. It produces two things. Claude generates a research brief that analyzes the 3 strongest opposing arguments with evidence, and it creates an opponent persona that holds the opposing view.